**Do I have to jump over to Chrome every time a task I started in the Claude desktop app needs a website?**

No. When both Claude Desktop and Claude in Chrome are installed, you have the option to start a task in the desktop app and let it handle the browser work without switching windows. Claude in Chrome is the browser extension that allows Claude to read, click, and navigate websites on your behalf, and having it alongside Claude Desktop is the condition for this option. On a Team or Enterprise plan, your organization can disable the behavior for its members, either by toggling the extension off entirely or by editing its Enterprise configuration.